Giving Claude the ability to search the web through the Claude API takes one entry in the request's tool list, and that entry has to be repeated in any request that resumes a turn stopped with `pause_turn` (the API's pause of a long-running server tool loop). Storing the list in a Python variable makes it easy to pass to both calls. The entry uses the name `web_search` and the type `web_search_20250305`:

```python
tools = [{"type": "web_search_20250305", "name": "web_search", "max_uses": 10}]
```